An employee-handbook assistant flagged a new corporate client on Friday, and each check since then has come back undecided. The account manager wants to know whether the client's traffic can move to the specially configured workspace in the meantime.

It should stay where it is. Under Enterprise Frontier Safeguards (EFS), a `programs.efs.status` of `pending` on the client's user profile means Anthropic hasn't made a decision. During that time the platform keeps the client's requests out of the workspace with EFS on, and it checks again later with `GET /v1/user_profiles/{id}`.

Anthropic usually decides within seconds, so a status that stays `pending` deserves a look. The fix to consult is the one for a mark made under the zero data retention (ZDR) terms.